**Q: Oops, I created an organization invite that shouldn't exist. How do I get rid of it from Go? I've been hunting for a params struct to pass and can't find one.**

There is no params struct to find. In the Anthropic Go SDK, the beta method `client.Beta.Organization.Invites.Delete` takes only two arguments: the context and the invite ID as a string. It sends DELETE /v1/organizations/invites/{invite_id} and returns `*anthropic.BetaOrganizationInviteDeleteResponse` along with an `error`.

```go
res, err := client.Beta.Organization.Invites.Delete(ctx, inviteID)
```

`client.Beta.Organization.Invites.Get` has the same argument list of context plus invite ID. The results differ, though: `Get` returns `*anthropic.BetaOrganizationInvite`, and `Delete` returns its own response type.